The code map template of the playground skill (Anthropic's Playground plugin) renders its architecture diagram inside an `<svg>` element whose nodes and paths are generated dynamically. A node, which stands for one component of the codebase, is a rounded rectangle carrying a title and a subtitle, and the subtitle shows the component's file path. A connection between two nodes is a curved bezier path with an arrow marker, and its styling depends on the connection's type.